A community radio station schedules studio slots with a Python agent on the Claude API. Now that failed tool calls are being caught, its developer plans a second code path that would send failures in their own message and restart the conversation afterward.

No second path is needed, because error handling leaves the rest of a manual tool loop unchanged. Results marked `is_error` go into the same `tool_results` list as successful ones. While `response.stop_reason == "tool_use"`, each pass ends the usual way:

```python
messages.append({"role": "assistant", "content": response.content})
messages.append({"role": "user", "content": tool_results})

response = client.messages.create(
    model="claude-opus-5-6",
    max_tokens=1024,
    tools=tools,
    messages=messages,
)
```

The first append records Claude's turn with its tool requests. The second returns all outcomes, good and bad, in one user message. The next request then carries the full history, and the `while` condition is checked again.